# Worked Example: One Text Message Through the Zoom Plugin's Chatbot Code

The chatbot example in the Zoom plugin, a partner-built Claude plugin in anthropics/knowledge-work-plugins, sends plain text with this helper:

```javascript
async function sendTextMessage(toJid, accountId, text) {
  return sendChatbotMessage(toJid, accountId, {
    body: [
      { type: 'message', text: sanitizeMessage(text) }
    ]
  });
}
```

Suppose the bot calls it with the text `'  Hello  '`.

**Cleaning.** `sanitizeMessage` trims the string to `'Hello'`, removes control characters with `/[\x00-\x1F\x7F]/g`, and cuts the result with `substring(0, 4096)` to respect a 4096-character limit. Had the argument not been a string, the helper would have returned an empty string.

**Shaping.** The message's `content` object holds a `body` array of typed elements. Here it is `body: [{ type: 'message', text: 'Hello' }]`. A `head` with a `text` title is optional, and this message has none.

**Authenticating.** `sendChatbotMessage` first calls `getChatbotToken()`, which uses the OAuth client_credentials flow. It base64-encodes `client_id:client_secret` into `credentials`, makes the request below, and returns `access_token` from the JSON reply.

```javascript
const response = await fetch('https://zoom.us/oauth/token', {
  method: 'POST',
  headers: {
    'Authorization': `Basic ${credentials}`,
    'Content-Type': 'application/x-www-form-urlencoded',
  },
  body: 'grant_type=client_credentials'
});
```

**Sending.** The function then POSTs JSON to https://api.zoom.us/v2/im/chat/messages, placing the token in an `Authorization: Bearer` header. A JID is Zoom's address-style identifier: `robot_jid` names the bot and `to_jid` names the recipient.

```javascript
const body = {
  robot_jid: process.env.ZOOM_BOT_JID,
  to_jid: toJid,
  account_id: accountId,
  content: content
};
```